**One Google issuer, many possible callers**

Anthropic's Workload Identity Federation (WIF) accepts Google-signed identity tokens through a federation issuer registered as `https://accounts.google.com`. That single issuer covers Cloud Run, Cloud Functions, App Engine, Compute Engine and Google Kubernetes Engine (GKE) with Workload Identity. Workloads are therefore told apart by federation rules, not by issuers. A rule states which tokens may be exchanged for a short-lived Claude API access token, and its `match` block holds the criteria. Make that block as narrow as the use case permits.

The subject claim needs particular care. In a Google token, `sub` carries the service account's numeric unique ID, such as `104892101234567890123`. The number is opaque and has no stable prefix. A `subject_prefix` that ends in `*` consequently matches arbitrary service accounts across every Google Cloud project, and any one of them could obtain a federated Anthropic token. For Google tokens, never use `subject_prefix`. Write the whole ID into `claims.sub`, which requires an exact match.

Four controls narrow a rule for Google Cloud, and each answers a separate question about the token:

| Control | Question it settles |
|---|---|
| `claims.sub` | Is this the service account with the expected stable ID? |
| `claims.email` | Does the account's readable address match too? |
| `audience` | Was the token issued for this consumer, or for another one? |
| `condition` (GKE, `format=full` tokens) | Does the token come from the nodes of the intended project? |

The controls do not substitute for one another. An exact `claims.sub` says nothing about the consumer that a token was issued for, and a pinned `audience` does not identify the service account.